On the task board for a dog-training advice app sits a ticket: "Send a text when our remaining Claude credit drops below 20%." The developer assigned to it cannot find any remaining amount to read.

No such amount exists for Claude in Microsoft Foundry. Usage is denominated in Claude Consumption Units (CCUs), and CCUs are not prepaid credits. There is no CCU balance to draw down and no commitment to sign up for. Billing happens after use: CCUs are metered hourly and invoiced monthly in arrears, so charges reach the Azure bill after the usage has taken place.

The goal behind the ticket, avoiding a cost surprise, fits Azure Cost Management, which monitors and forecasts costs associated with Claude usage. The ticket can be rewritten around watching spend there.